An office administrator receives a finished write-up of portfolio changes and needs to know who signs it and how it is kept. The end of the Rebalance Rationale Memo, a template in Anthropic's Claude for Financial Advisors plugin, covers both questions. Section 7, Approval, is a table:

```
| Role | Name | Date |
|---|---|---|
| Advisor | | |
| [Reviewer / CCO if required] | | |
```

The advisor's row takes a name and a date. The second row is for a reviewer or CCO (chief compliance officer) and applies only if one is required. Beneath the table, the memo closes with the note "Retain per firm books-and-records policy (Rule 204-2)." The administrator collects the names and dates, then files the memo according to the firm's own books-and-records policy, since the template itself gives no retention period.